A good API key can still produce 401 `authentication_error` when an intermediary sits between your client and the Claude API. Check which header the proxy or gateway reads. If it looks at `X-Api-Key` alone, it will not find a key sent as `Authorization: Bearer`, which is how Claude SDK and `ant` CLI releases that default to API version `2026-10-21` send it (Microsoft Foundry clients are the exception). Updating the gateway to read `Authorization` is the fix.